An operations lead, Dele, wants to understand what happened during a Cowork run in Anthropic's cloud: what his colleague asked for, what came back, and which tools were used along the way. He also hopes to see a screenshot the colleague mentioned.

The Claude Compliance API calls such a run a remote session, meaning a Cowork session that runs in an Anthropic-managed cloud environment. Its transcript comes from this endpoint:

```
GET /v1/compliance/apps/sessions/remote/{claude_remote_session_id}/messages
```

The response holds the user prompts, the assistant responses, and the tool calls together with their results, which covers his first three questions. Two kinds of content are left out: thinking blocks and images are not included. Dele will get the requests, replies and tool activity, but the screenshot will not appear in this transcript.